**Onboarding letter: workspaces and service accounts for our Go, C# and PHP developers**

Welcome to the infrastructure team. Part of your job is looking after the identities that our workloads use on Claude Platform through Workload Identity Federation (WIF). A workload presents an OIDC token, a federation rule matches it, and the resulting token acts as a service account (`svac_...`).

Start by finding the resources in your SDK. Go and C# capitalize each segment: `client.Organization.ServiceAccounts` for service accounts, `client.Organization.Federation.Issuers` for registered identity providers and `client.Organization.Federation.Rules` for rules. PHP uses arrows and lower camel case: `$client->organization->serviceAccounts`, `$client->organization->federation->issuers` and `$client->organization->federation->rules`. All of them need an OAuth access token with the `org:admin` scope.

Much of the work concerns workspaces. Membership comes before access: a federated token can act in a workspace only if its service account is a member of that workspace. The organization's default workspace needs no action, because every service account has an implicit membership there. Any other workspace requires an explicit one.

It helps to know the Claude Admin API routes underneath the SDKs. A single account lives at:

```
/v1/organizations/service_accounts/{service_account_id}
```

`GET` reads it and `POST` updates it. Its explicit memberships live one segment deeper:

```
/v1/organizations/service_accounts/{service_account_id}/workspaces
```

Use `GET` and `POST` there to view and add memberships. To take an account out of a workspace, send `DELETE` with the workspace ID appended, as in `.../workspaces/{workspace_id}`.

For your first task, pick the reporting job's service account, read its memberships and add the analytics workspace before the job's federated tokens are pointed there.